**`stop_details` on idle events**

`stop_details` is a field on idle events in Claude Managed Agents (beta), spelled `stopDetails` in Java and PHP and `StopDetails` in C# and Go. A client that learns of refusals or failed turns from `stop_reason` should read it in addition once a session uses async tools, the setting that lets the agent keep working while tool calls run. The client should watch for `session.error` events as a third signal.